**Improving accuracy when Claude sees only category names**

Moderation results can fall short in complex cases even after ordinary prompt engineering. If the prompt sent to the Claude API contains nothing but names such as `Hate`, `Privacy` and `Specialized Advice`, the next step is to say what each name covers. The developer writes a definition for every unsafe category, adds phrases related to it, and includes that text in the prompt next to the name. Anthropic counts this among its advanced performance strategies for content moderation and calls it "Define topics and provide examples."